# Questions and answers: user groups and plugin access in Claude

On Claude Enterprise, a plugin has an organization-wide availability and can also have a separate availability for each user group. These answers cover common surprises.

**A plugin is Required for the organization. Why doesn't one member have it?**
Check the member's groups. A group's setting replaces the organization-wide one for its members, even when the group's setting is stricter. Someone who is only in a group set to **Not available** goes without the plugin.

**Can a group get a plugin that's hidden from everyone else?**
Yes. A plugin that's **Not available** organization-wide can be **Installed by default** or **Required** for a group.

**A member is in a group set to Not available but can still install the plugin. Why?**
They may belong to a second group with a different setting. Among several groups, the most permissive setting applies. From most to least permissive, the order is **Required**, **Installed by default**, **Available to install**, **Not available**.

**The picker says "No groups in this organization." Where do groups come from?**
The picker uses the groups at **Organization settings > Groups**. Sync them from your identity provider through SCIM, or select **Add group** on that page.

**What can a Team plan do without groups?**
Team has no group setting, but you can still run a small pilot. With **User-created skills** or **Members can create plugins** turned on, use **Add > Upload plugin** on your plugins page to upload the plugin to your own account, then share it with specific people. Add it for the organization and set its availability after the pilot ends.